**In what order do the ZoomMtg startup calls go? I keep seeing init, join and some WASM calls and can't tell which waits on which.**

For Client View in the Zoom Meeting SDK for Web, the partner-built Zoom plugin's skill gives this sequence: check browser compatibility, optionally set the CDN path, preload the WebAssembly modules, load language resources, initialize, then join. The last two steps are nested in callbacks. `ZoomMtg.init()` runs inside `ZoomMtg.i18n.onLoad()`, and `ZoomMtg.join()` runs inside init's `success` callback.

```javascript
console.log('Requirements:', ZoomMtg.checkSystemRequirements());
// ZoomMtg.setZoomJSLib('https://source.zoom.us/{VERSION}/lib', '/av');
ZoomMtg.preLoadWasm();
ZoomMtg.prepareWebSDK();
ZoomMtg.i18n.load('en-US');
ZoomMtg.i18n.onLoad(() => {
  ZoomMtg.init({
    leaveUrl: '/meeting-ended',
    success: () => {
      ZoomMtg.join(joinPayload);
    },
    error: (err) => console.error('Init failed:', err)
  });
});
```

Here `joinPayload` is the object holding the signature, meeting number, user name and `passWord`.